A smart-thermostat maker has its own script that checks a firmware image, and the engineers want their agent to be able to ask for that check by name.

A custom tool in Claude Managed Agents covers this. It is one entry in the `tools` array given to `client.beta.agents.create` in the TypeScript SDK, made of `type: "custom"`, a `name`, a `description`, an `input_schema` written in JSON Schema, and a `permission_policy`:

```typescript
const agent = await client.beta.agents.create({
  name: "Firmware Assistant",
  model: "claude-opus-5-6",
  tools: [
    {
      type: "custom",
      name: "check_firmware",
      description: "Check a firmware image",
      input_schema: {
        type: "object",
        properties: {
          image_path: { type: "string", description: "Path to firmware image" },
        },
        required: ["image_path"],
      },
      permission_policy: { type: "auto" },
    },
  ],
});
```

The schema describes the input that the agent supplies, here a required `image_path`. A call shows up on the session's event stream as `agent.custom_tool_use`, carrying `name` and `input`, and its `evaluated_permission` decides whether your code runs it.